**Q: We only use Claude through a cloud provider. Where do we register our cloud accounts for the Cyber Verification Program, and do we really need an Anthropic login?**

You do it in the Verification Portal, and yes, you need an Anthropic account to use the portal, even if your organization only uses a cloud provider.

To use Cyber Verification Program (CVP) access on a cloud provider, link each cloud account in the portal. Depending on the provider, that means your AWS account, your Google Cloud project, or your Azure subscription. Every account you plan to use needs its own link. The Cyber Verification Program article in the Claude Help Center gives the linking steps for each platform.